A game studio's bug-triage agent on the Claude API narrates every step ("Now I'll check the crash log...") and finishes with an essay, when the testers want only a severity and an owner. An engineer strips the extra text with a script afterward, which saves no waiting, since the text has already been generated.

The fix is to have less output to wait for. She can ask in the prompt for a short output shape, or use structured outputs for the severity and owner. She can ask for no commentary, since this agent writes text between tool calls. She can also lower effort, either overall or only on routine turns such as fetching a log, because effort can be tuned per request or per turn.

Lower effort trades some accuracy for speed, so she should rerun her eval against its quality bar afterward.